**The numbers next to the actions in `/mcp` are gone. I used to press a digit. How do I pick one now?**

Use the arrow keys to move to an action and press Enter. Claude Code 2.1.327 (November 17, 2026) reworked the MCP server pages in `/mcp`, and actions stopped being numbered unless you are in screen reader mode. In the same change, local, remote and agent servers were given one shared layout, so a server's page is arranged the same way whichever of the three kinds it is. Menus on those pages end in Back. The missing digits are intended and are not a rendering fault.